A `result.type` of `"stopped"` appears on a Claude Managed Agents (beta) dynamic workflow run that the agent has stopped. The client brings this about by sending a `user.message` that asks the agent to stop its runs, since no client event, `user.interrupt` included, ends a run. That message returns 400 while the session is `idle` with `budget_reached`, until the budget is raised or removed. It also returns 400 while the session is `idle` with `requires_action`, though with async tools it is usually accepted.